A function that accepts any kind of content block in the Python Agent SDK has six types to account for: `TextBlock`, `ThinkingBlock`, `ToolUseBlock`, `ToolResultBlock`, `ServerToolUseBlock`, and `ServerToolResultBlock`. Rather than listing them all in a type annotation, use the single name that the SDK defines as their union, `ContentBlock`.

```python
def show(block: ContentBlock) -> None:
    if isinstance(block, TextBlock):
        print(block.text)
    elif isinstance(block, ToolUseBlock):
        print(block.name)
```